Claude has offered a marine biologist three possible rules for when she could rely more on a future model. One says to cut her manual review after a short streak of good results, which feels hasty for samples that take a season to collect.

Lesson 39 of Claude Academy's AI Fluency for Scientists (beta) tells learners not to accept such a rule as drafted. She picks the rule that matters most to her and pushes back on it by asking what would go wrong if she acted too early. The guideline for the threshold is that the more a mistake would cost, the more passing runs in a row of that benchmark item she should ask for. A lost season argues for a longer streak. Checks that protect patients or that a regulator requires stay in place regardless.